The clinical-trial-protocol skill in Anthropic's anthropics/life-sciences repository calls for compliance with the General Data Protection Regulation (GDPR) if a study has EU participants or sites. That includes a Data Processing Agreement between sponsor and sites, and participant rights of access, rectification, erasure, portability and restriction of processing. The legal basis is participant consent and legal obligations. A retention period is specified, per ICH-GCP at least 2 years after last approval or longer per regulations, and a Data Protection Officer is appointed if required.